**I heard the Merchkit plugin for Claude has tools for jobs and events as well as for catalog entities. Is that correct, and what are they called?**

That is correct. Merchkit's listing in the Claude marketplace includes two job tools, `get_job` and `list_jobs`, and one event tool, `list_events`. The entity tools are `create_entity`, `get_entity`, `list_entities` and `update_entity`. Four more tools sit alongside these: `list_variants`, `get_references`, `get_completeness` and `list_channels`. These eleven are part of a longer tool list for the Merchkit plugin, which also has separate tools for attributes, attribute classes and grid views.